**If I use the Messages API, Anthropic runs the agent loop for me, right?**

*I assumed any Claude API product came with that handled.*

No. On the Messages API you write the agent loop yourself, and you run your own tools and infrastructure. That is the reason it gives you the most control of the three paths for building with Claude: those pieces stay in your code and on your systems.

If you want the loop supplied, consider the other two paths. The Claude Agent SDK provides the agent loop and tool execution, though in a process that you still operate. Claude Managed Agents goes furthest, with Anthropic hosting the agent loop, tool execution, and runtime. Pick the Messages API when keeping control matters more to you than offloading work.